**Skipped versus delayed events under MCP webhook throttling**

A server protecting itself may either slow deliveries down or drop events altogether, and the MCP Events extension (SEP-3415, Final, created 2026-10-05) gives each case its own signal. Events that are skipped outright are reported as a gap: a `gap` envelope sent to the webhook, or `truncated: true`. Slowed deliveries can be described with advisory fields, which appear only from servers that actually rate-limit their outbound traffic. Those fields are `throttled` and `retryAfterMs`, found in the `deliveryStatus` object of an `events/subscribe` refresh response.